A gym chain's workout-plan generator was inherited by a new developer, along with three Azure subscriptions that all call Claude through Microsoft Foundry. She wants to document what Anthropic keeps from those calls and starts by reading the settings in the company's Claude Console organization.

Those settings won't answer the question, because a Console organization's data retention settings don't apply to Foundry calls. On Foundry, Anthropic is the party that configures what it retains, and it does so per Azure subscription. The answer for one of the three subscriptions can't be assumed for the others.

To learn the settings, she contacts either the chain's Anthropic account team or its Microsoft seller and asks about each subscription. Anthropic's documentation on "Retention regardless of arrangement" separately describes what Anthropic can retain under any arrangement.